Hiroshi develops software for a library and gave Claude an ISBN lookup through a Claude Code mod in a plugin named `shelf`. The catalogue server sometimes answers with an error, and he wants Claude to be told when that happens. He is also unsure where the ISBN arrives in his handler.

Both answers lie in the `tool.call` hook, which runs when Claude calls the mod's tool. The tool's arguments are fields of the event object `e`, so an argument named `isbn` is `e.isbn`. The hook returns `{ result: ... }`, and Claude reads that as the tool's result. Returning a result on failure too lets Claude learn that the lookup failed:

```javascript
on('tool.call', { tool: 'mcp__shelf__book' }, async ($, e) => {
  const response = await $.http.fetch('https://catalogue.example.com/api/' + encodeURIComponent(e.isbn))
  return { result: response.ok ? response.text : 'Lookup failed with status ' + response.status }
})
```

On an error status, Claude reads `Lookup failed with status` followed by the number.